**Which headers a request to `POST /v1/agents` can carry**

When assembling a request that creates an agent in Claude Managed Agents, a developer has three Anthropic headers to consider. One holds the beta opt-in: `anthropic-beta` must contain `managed-agents-2026-04-01`, since the Create Agent endpoint of the Claude API is in beta. The other two are optional and hold plain string values. Their names are `anthropic-version` and `anthropic-workspace-id`.